The proxy of an MCP tunnel on Claude Platform (research preview) is Anthropic's routing component, and it goes by two identifiers. `mcp-proxy` is the image name, the Compose service name and the Helm container name. `mcp-gateway` shows up in configuration: the path inside the container is `/etc/mcp-gateway/config.yaml`, and the related Helm values use the prefix `gateway.config.*`. Both identifiers refer to one and the same component.